**Three things a client says to an agent: a message, a goal, a result**

Input reaches a session in Claude Managed Agents (a beta, enabled by `anthropic-beta: managed-agents-2026-04-01`) as typed events. The SendEvents request body wraps them in an array named `events`, and each element's `type` determines which other fields it carries. Three event types correspond to three different intentions.

The first is conversation. A `user.message` holds a `content` array, and text inside it is a block of the form `{"type": "text", "text": ...}`. A complete request body looks like this:

```json
{
  "events": [
    {
      "type": "user.message",
      "content": [{ "type": "text", "text": "Summarize yesterday's build failures." }]
    }
  ]
}
```

The second is a goal. A `user.define_outcome` event has no `content` array at its top level. It states the goal in `description`, supplies a `rubric`, and can set `max_iterations`:

```json
{
  "type": "user.define_outcome",
  "description": "Build a DCF model for Costco in .xlsx",
  "rubric": { "type": "file", "file_id": "file_01..." },
  "max_iterations": 5
}
```

The third is an answer to a custom tool call. A `user.custom_tool_result` event names the tool use in `custom_tool_use_id`, places the output in a `content` array like the one a message uses, and flags failure or success with the boolean `is_error`:

```json
{
  "type": "user.custom_tool_result",
  "custom_tool_use_id": "sevt_abc123",
  "content": [{ "type": "text", "text": "3 builds failed" }],
  "is_error": false
}
```

Messages and outcomes can also be supplied at session creation through `initial_events`, which accepts only `user.message` and `user.define_outcome`. Tool results cannot be sent that way.